**Background code doesn't start after you listed tools at launch**

If Claude sits waiting on its JavaScript in Claude Code's experimental Code Mode when you wanted it to run in the background, look at the command that launched the session. A list of tool names on that command line is one known cause. Open a fresh session in auto mode with Code Mode turned on, for example with the command below, and don't pass `--tools` this time.

```bash
claude --permission-mode auto
```